`sandbox.allowNestedUserNamespaces` is a Claude Code setting that goes in `settings.json`. When it is set to `true`, commands that Claude Code runs in its sandbox on Linux can create user namespaces. Anthropic attaches a warning to it: while the setting is on, code from a sandboxed command can end up running outside the sandbox, so none of the sandbox's restrictions should be relied on during that time.